**Q: I toggle server-side fallback per message: beta on for prompts likely to be refused, off for the rest. Anything wrong with that?**

It breaks once a fallback has happened. Server-side fallback, the Claude API beta that retries a refused request on another model, can put a `fallback` block in a response. When that block is in the history you send back, the request needs a `server-side-fallback` beta, such as `server-side-fallback-2026-07-01`, for the API to accept it. A turn with the beta switched off fails with a 400 `invalid_request_error`:

```text
messages.{i}.content.{j}: Input tag 'fallback' found using 'type' does not match any of the expected tags: {tags}
```

Decide per conversation instead of per message, and keep the beta on every request of that conversation.